A hardware store owner sees one payout that is 0.30 away from the bank deposit in his books and another that is 12.00 away. He asks which gaps deserve his time.

The month-end-prep skill in Anthropic's small-business plugin matches each payment processor settlement deposit against the ledger's bank deposit line using fixed rules. When the amount and date agree within 2 days, the deposit is marked as reconciled. A difference under 0.50 is treated as rounding or a fee, and it is noted but not flagged. A difference of 0.50 or more is flagged with the delta amount, meaning the size of the gap. These thresholds are in the business's own currency. Under those rules his 0.30 gap gets a note, and his 12.00 gap is flagged with a delta of 12.00.